**`dialogExpiry` in a Claude Code `claude -p` session**

`dialogExpiry` sets how long a non-interactive `claude -p` session keeps a cross-session message that the inbound default has held. The inbound default is the permission-mode rule Claude Code uses when no `crossSessionInbound` value applies. A `-p` session can't display the approval dialog, so the message waits for the same deadline the dialog would use, five minutes by default. If a mode or settings change allows the message before then, Claude Code delivers it. Once the deadline passes, Claude Code drops it and tells the sender it expired, provided that sender is reachable.